**How to recruit and equip champions for a Claude rollout**

In Claude Academy's playbook for rolling out Claude across an organization, champions are enthusiastic adopters who drive adoption among their peers.

**1. Know the profile.** Look for a power user who already gets value from AI tools, whether Claude or something else. The person should be willing to build and experiment for the team, and admins should trust them to collect departmental feedback and raise blockers.

**2. Find candidates.** Anthropic provides per-user activity data, which reveals power users early. Function leads can also nominate people. Aim for 1 champion per 25–50 users, with technical and non-technical people from different departments. Bring in sceptics alongside enthusiasts, since a pilot made up only of enthusiasts gives false positives.

**3. Equip them.** Each champion needs:

- permission to create skills (instructions that tell Claude how to do a specific task); consider also turning on peer-to-peer skill sharing for the pilot group
- a 30-minute orientation on skills, plugins (packages of skills and connectors) and your governance model
- a Slack channel or Teams group where champions from all departments share what works
- Anthropic's pre-built plugins as starting points
- recognition for what they contribute

**4. State the expectations.** A champion builds 2–3 starter skills for the team, helps teammates audit workflows and come up with use case ideas, and runs a skills workshop. The champion also owns and maintains the department's plugins, noticing when a sub-team needs its own (Marketing vs. Demand Gen, for example). Ongoing duties are reporting what is and isn't working in the champions channel and reviewing the department's skills once a quarter.